How much Zoom Video SDK usage changed from one month to the next is expressed as a percentage of the earlier month's participant-minutes, meaning the total of all participants' session durations. With `prev` as last month's value and `curr` as this month's, the change is shown to one decimal place followed by `%`. A prior month with zero usage produces `'N/A'` instead of a number. The partner-built Zoom plugin (anthropics/knowledge-work-plugins) computes this `growthRate` field inside `getYTDUsage()`, its year-to-date example.

```javascript
growthRates.push({
  period: monthlyBreakdown[i].period,
  growthRate: prev > 0 ? ((curr - prev) / prev * 100).toFixed(1) + '%' : 'N/A'
});
```